**`projectConfigRoot` and process working directories**

`projectConfigRoot`, the TypeScript Agent SDK option naming the trusted checkout that `cwd` is a worktree of, also determines where certain processes start. When it is set, hooks, helper scripts such as `apiKeyHelper`, and stdio MCP servers all start with that directory as their working directory. The option requires Claude Code v2.1.275 or later. With the options below, those processes start in `/path/to/project`.

```typescript
const options = {
  cwd: "/path/to/worktree",
  projectConfigRoot: "/path/to/project",
};
```